**Timeline: how disclosure status changes the bar-date verdict**

Screen 4 of `/ip-legal:invention-intake`, an invention-screening skill in the ip-legal plugin of Anthropic's claude-for-legal repository, covers public disclosure and bar dates. It asks whether the invention has been disclosed, sold, offered for sale or publicly used. The skill regards it as the most time-sensitive screen, since the answer can end patentability absolutely or start a clock that nobody can stop. The verdicts (✓ clear, 🟡 flagged, 🔴 red flag) follow an unfiled invention through time.

**Before any public disclosure: ✓ Clear.** Internal use, draft papers not yet submitted, confidential customer demonstrations under a nondisclosure agreement (NDA) and beta releases to named parties under NDA are usually not "public" for § 102 purposes. The skill adds that this depends on the facts, and it has Claude flag any disclosure to a customer or outside party for the prosecution team, NDA or not.

**The moment of a public disclosure before filing: 🔴 Likely barred abroad.** The EU, China, Japan and most countries outside the US apply an absolute novelty bar, so any public disclosure anywhere counts. Where the business cares about foreign rights, the skill calls this potentially fatal even if the US is still open.

**Within 12 months of the disclosure: 🟡 Clock is running.** The US one-year clock has started, and foreign rights may already be lost. The skill treats this stage as urgent: confirm the disclosure date and route to filing immediately.

**More than 12 months later: 🔴 Likely barred in the US.** An invention publicly disclosed, sold or offered for sale in the US more than 12 months ago has outrun the one-year grace period of 35 U.S.C. § 102(b).

These verdicts are first-pass screening results, and a registered patent attorney or agent decides uncertain cases.